**I use the Agent SDK with an API key. Does the June 15 change affect me?**

*Heard Agent SDK billing changes on June 15, 2026. My app uses an API key from Claude Platform. Do I need to migrate, and where's my credit?*

Nothing changes for you, so there's no migration to do. If you run the Claude Agent SDK with a Claude Platform API key, pay-as-you-go billing continues as before. You also don't receive an Agent SDK monthly credit. The June 15, 2026 change concerns Claude subscription plans: eligible Pro, Max, Team, and Enterprise users can claim a monthly credit for Agent SDK usage, and that usage no longer counts toward their plan's usage limits. Accounts working through an API key are outside that arrangement.